On his second day, a new hire types a slash command that a coworker recommended into Claude Code, Anthropic's terminal coding tool. It doesn't run. He can't tell whether he misspelled it or whether something in the company's setup has switched it off.

Two changes in Claude Code 2.1.326 settle the question. Commands that are off because of the provider, the sign-in, or an environment variable such as `DISABLE_TELEMETRY` now say why, instead of answering "Unknown command". And `/status` gained a row that says when the provider or an environment variable such as `DISABLE_TELEMETRY` turns features off.

On 2.1.326 he reads the reason the command gives, then runs:

```
/status
```

The new row tells him whether his provider or an environment variable is turning features off.